**I've now written the same `while stop_reason == "tool_use"` loop for three Claude projects. Is there something built in that does it?**

Yes, the tool runner, an abstraction in the Claude SDKs found under the beta messages namespace (in Python, `client.beta.messages.tool_runner()`). It takes over the whole agentic loop you've been writing: calling the Claude API, checking `stop_reason`, running the requested tools, appending their results and repeating.

Your part shrinks to three steps. Define each tool as a function, hand the list of functions to the tool runner, and fetch the final message when the loop finishes. In the Python SDK, the `@beta_tool` decorator makes a function runnable as a tool, and `.until_done()` on the runner gives you that final message.